An exception while reading a Claude API response in Java can come from unwrapping a block as the wrong variant, for example treating a text block as thinking. `asThinking()` throws in that case, so it belongs behind an `isThinking()` check. Code that would sooner skip the check can use the `Optional<T>` accessors on `ContentBlock`, namely `.thinking()` and `.text()`, with `.ifPresent(...)` or in a stream:

```java
Message response = client.messages().create(params);
response.content().stream()
    .flatMap(block -> block.text().stream())
    .forEach(textBlock -> System.out.println(textBlock.text()));
```